**Can I skip `role:` when creating a message object in Ruby?**

*It's always a user message in this method, so repeating the role seems pointless.*

Yes, if you build the role's class directly. In Ruby SDK v2, for Claude API version `2026-10-21`, both of these lines give you an `Anthropic::UserMessageParam`:

```ruby
Anthropic::UserMessageParam.new(content: "Hello, Claude")
Anthropic::MessageParam.new(role: :user, content: "Hello, Claude")
```

The second form picks the class from `role:`, so it raises an `ArgumentError` when `role:` is missing or isn't one of the three roles (user, assistant, system). It also takes keywords only, so a hash has to be passed as `MessageParam.new(**hash)`.